**Login form or Claude sign-in: how the server decides**

A request from Claude reaches a connector's authorization endpoint, and the server needs to know which button the person pressed in Claude's dialog box. After **Use a different login**, the request carries no hint. After **Continue with Claude**, it carries one extra parameter asking the server to bypass its login form and sign the person in with Claude. In the signing in with Claude beta, that parameter is `idp_hint=claude`.